**Troubleshooting: a Claude Code skill prompts for tools it lists in `allowed-tools`**

*Symptom.* A personal or project skill names tools in `allowed-tools`, the frontmatter field that lets Claude use them without asking, yet Claude Code asks for approval. Two of your organization's managed settings can cause this. Type `/status` in a Claude Code session to investigate both.

*Cause 1: hooks are locked to plugins.* If managed settings list `hooks` in `strictPluginOnlyCustomization`, a personal or project skill that declares `hooks` in its frontmatter loses its pre-approval, apart from certain exempt skills. When `/status` shows `Enterprise managed settings`, ask your administrator whether `strictPluginOnlyCustomization` lists `hooks`.

*Fix.* Delete `hooks` from the skill's frontmatter. Those hooks don't run under the setting anyway, so removing them costs no working behavior. If you need the hooks, move the skill into a plugin that you install from a marketplace.

*Cause 2: only managed permission rules apply.* With `allowManagedPermissionRulesOnly` set in managed settings, Claude Code ignores `allowed-tools` in project and personal skills, and in certain other sources. For project and personal skills this behavior requires Claude Code v2.1.282 or later. `/status` lists every skill whose `allowed-tools` has been ignored so far in the session, so look for yours there after invoking it.

*What to expect.* The tools that an affected skill lists are checked against your organization's managed rules and go through the normal permission prompt. Removing `hooks` addresses the first cause only.